Rosa writes internal documentation, and a team lead has asked her for an exact inventory of what Claude can call once it is connected to their telemetry platform.

The Bronto connector's listing in the Claude marketplace names 16 tools:

```
create_monitor
create_saved_search
get_all_datasets_keys
get_coverage
get_datasets
get_datasets_by_name
get_error_summary
get_key_values
get_keys
get_saved_searches
get_usage
run_saved_search
search_logs
search_monitors
timeseries
validate_monitors
```

Two names begin with `create_`, nine begin with `get_`, and two begin with `search_`. The remaining three are `run_saved_search`, `timeseries` and `validate_monitors`. Rosa can note beside `create_monitor` that Bronto's listing says monitors are always created muted and page no one until they are reviewed in Bronto.